`InputRequiredResult` is a response that a Model Context Protocol (MCP) server MAY give to `prompts/get`, the request for one prompt template, in specification version 2026-07-28. It indicates that additional input is needed before the prompt can be resolved, and it follows the multi round-trip requests mechanism. When the client retries the request, it includes `inputResponses` in the request parameters, plus `requestState` if the server provided one.